**Q: Got a JSON dump of mixed Claude Tag API objects. How do I join them back to our Slack data, and which are channels?**

Read `type` first: it's `slack_channel` for a channel and `slack_workspace` for a workspace.

Slack's own IDs are under the `slack` field. A channel has both `workspace_id` and `channel_id` there, while a workspace has `workspace_id` only. Join channels on the pair and workspaces on the single value.

Apart from that, the two objects have the same fields. Each one holds its IDs, its settings along with the source of each setting, and the times when it was set up and last changed. The Claude Tag API is a beta that only Claude Enterprise organizations can use.